`/deadlines` is the case deadline tracker in Claude for Law School Clinics, a plugin in Anthropic's anthropics/claude-for-legal repository. It lets users add deadlines, shows a rollup across cases with warnings at 14, 7, 3 and 1 days, and flags anything overdue. The command does not calculate a deadline from a triggering event. The student does that math according to local rules.